The outer loop in the Claude Academy course "AI Fluency for creative work" is the Delegation-Diligence loop. It is applied to an actual decision, breaking down when and how to bring AI into creative work. This part of the course also names common pitfalls of using AI in a creative practice and trains learners to recognize when they should step back and not delegate.